**A bird-sightings digest that needs only the counts**

Each morning a birdwatching service has Claude Opus 5.6 read a regional sightings page, filter it with code and report rare species. The service passes the API response to a job queue and has no use for the page itself.

The web fetch tool's `response_inclusion` parameter, which requires `web_fetch_20260318` or later, leaves out fetch results that a completed code execution call in the same response consumed. With the Python SDK:

```python
client = anthropic.Anthropic()

response = client.messages.create(
    model="claude-opus-5-6",
    max_tokens=4096,
    messages=[{"role": "user", "content": "Fetch https://example.com/sightings and list rare species."}],
    tools=[{"type": "web_fetch_20260318", "name": "web_fetch", "response_inclusion": "excluded"}],
)
```

The API enables code execution automatically for this filtering. Token usage does not change, and results from direct calls or paused code execution calls still come back in full.